**Decision guide: retry, alert or rethrow in a Zoom S2S OAuth service**

The Zoom plugin in anthropics/knowledge-work-plugins has a guide to backend automation with Server-to-Server (S2S) OAuth, and its example code responds to different failures in different ways.

*Did the token request fail with `invalid_client`?* The guide reads this as invalid credentials. Its handler logs "Invalid Zoom credentials" and alerts operations with the message "Zoom integration broken - check credentials". The request in question is a POST to `https://zoom.us/oauth/token`. Its body is `grant_type=account_credentials&account_id=` followed by the Account ID, and its `Authorization: Basic` header holds `CLIENT_ID:CLIENT_SECRET` in base64. A successful call returns `access_token` and `expires_in`.

*Did an API call return HTTP 429?* That status means the call was rate limited, so the guide waits and tries again. Its `retryRequest` wrapper has a default of `retries = 3` and uses exponential backoff, sleeping `Math.pow(2, i) * 1000` milliseconds, where `i` counts attempts from zero.

*Did the wrapped call fail in some other way?* The wrapper does not retry. It rethrows the error to the caller.

*Is token acquisition itself working?* Two tests exercise the guide's token helper, `getZoomToken()`, and its Redis client.

```javascript
it('should get valid access token', async () => {
  const token = await getZoomToken();
  expect(token).toMatch(/^[A-Za-z0-9_-]+\.[A-Za-z0-9_-]+\.[A-Za-z0-9_-]+$/);
});

it('should cache token in Redis', async () => {
  await getZoomToken();
  const cached = await client.get('zoom_s2s_token');
  expect(cached).toBeTruthy();
});
```

One test checks the token's shape, three segments joined by dots, and the other checks that the cache key was filled.